**My agent goes silent for minutes whenever it calls my deploy tool. Can users still talk to it somehow?**

Yes, with async tools in Claude Managed Agents. Managed Agents is in beta and uses the header `managed-agents-2026-04-01`. In the situation you describe, the slow tool leaves your users unable to ask the agent anything until it returns. Once async tools are on for a session, the agent can carry on with other work and reply to incoming messages during the time its tool calls are running. It does this by writing short scripts and making the tool calls from those scripts.

You enable the feature when you create the session, and your client then answers every tool call as that call's event comes in.